**Filling a file-input element from the browser toolset**

Putting one or more files into a page's file-input element through the Claude platform's beta Messages API has two conditions. The element has to be given as a reference of type `BetaBrowserRefTarget`:

```json
{"type": "ref", "ref": "ref_7"}
```

The files have to be named in `paths`, in `document_ids`, or in both. Leaving out the optional `tab_id` sends the action to the active tab. The tool is `file_upload`, and its input type is `BetaBrowserFileUploadInput`.